Someone with a large body of material for Claude faces a fixed context window, the working memory that caps how much content one chat can hold. Loading just the relevant content into that window is a more efficient way to handle larger amounts of information. The technique that does this is retrieval-augmented generation (RAG), and the Claude feature that uses it is projects.